A Zoom Scribe batch-mode request goes to `POST /jobs` and requires three fields: `input`, `output` and `config`. Batch mode is the asynchronous route for archives, long media and many files. According to the Scribe skill in the partner-built Zoom plugin (anthropics/knowledge-work-plugins), it supports the input modes `SINGLE`, `PREFIX` and `MANIFEST`. The skill notes that the storage provider currently surfaced in the OpenAPI specification is `S3`.